A security engineer's scheduled review failed overnight with `subtype=error_max_structured_output_retries`, and his first instinct is to delete the saved session and start over.

That would target the wrong thing. The Claude Cookbook's `scheduled_review.py` (Claude Agent SDK for Python) asks for a structured reply, a verdict and findings validated against a schema. The line

```
REVIEW-RUN-INCOMPLETE ... subtype=error_max_structured_output_retries
```

comes with exit code 1 and has two possible causes. Either the reply repeatedly failed schema validation, or a model fallback retracted a completed reply when no retry was left to replace it.

Neither cause is a session problem, so the script keeps its session file, `.last_review_session`, and the saved history remains available to resume. The failure still warrants an alert. If he recently customized the review schema, it is worth remembering that the script carries its own copy of the schemas and reply readers, separate from the notebook's.